Per-model cost figures for the Claude API change with each model release, so numbers recalled from memory are a poor input for a savings estimate. A lever's ceiling should pair the workload's measured or estimated spend components with Anthropic's published measured expectations, read from a current copy. When the fetch fails, fall back to a relative bucket such as largest, medium or small. The page to fetch is Cost Optimization.